Verifying identity, finding the data in one system after another and assessing exemptions are steps on the way to answering a Data Subject Access Request (DSAR). The Privacy Legal plugin on the Claude marketplace includes a component that guides a user through such steps and then drafts the reply, whether the request concerns access, deletion, portability or correction. That component is named dsar-response.